Newly responsible for keeping her team current on privacy rules, an attorney finds more news each week than she can read and needs to decide what to watch. The compliance-check skill in Anthropic's Legal Productivity Plugin lists five areas to monitor. Regulatory guidance covers new or updated guidance from supervisory authorities such as the ICO, CNIL, FTC and state AGs. Enforcement actions are fines, orders and settlements, which signal regulatory priorities. Legislative changes include new privacy laws, amendments to existing laws and implementing regulations. Industry standards means updates to ISO 27001, SOC 2, NIST frameworks and sector-specific requirements. Cross-border transfer developments include adequacy decisions, updates to SCCs (one mechanism for international data transfers) and data localization requirements. She can sort her reading under these five headings.